Checking text for Claude's embedded watermark isn't open to everyone yet. Two groups currently qualify. The first is eligible organizations, with media, fact-checkers, regulators, law enforcement, educational organizations, independent researchers, and EU civil society groups as examples. The second is select enterprises that must verify marks on their own Claude outputs for their obligations under the EU AI Act. This private preview of watermark detection is planned to expand, with broader detection API access over time. To register interest, fill out the Claude Watermark Detector Access Request Form.